Working paper organization in the audit-support skill of Anthropic's finance plugin places SOX testing files under `SOX Testing/`, then `[Year]/`, then a folder per control area. The folders are Scoping and Risk Assessment, Revenue Cycle, Procure to Pay, Payroll, Financial Close, Treasury, Fixed Assets, IT General Controls, Entity Level Controls, and Summary and Conclusions. The last holds Deficiency Evaluation and Management Assessment. Revenue Cycle holds Control Matrix, Walkthrough Documentation, Test Workpapers (one per control), and Supporting Evidence.